**Q: As I understand it, of JetBrains, Qodo and Tabnine, Qodo is the one for governing custom agents across the development lifecycle. Do I have that right?**

That matches Qodo's entry in Anthropic's "Powered by Claude" directory of businesses that use Claude. Qodo provides a unified platform for organizations to deploy and govern custom agents across the entire SDLC (software development lifecycle), from initial coding to agentic code review. The other two are also listed under Coding tools. JetBrains develops developer tools and IDEs, including IntelliJ IDEA and PyCharm. Tabnine builds AI infrastructure for development teams, and its listing says the platform embeds context-aware AI into the software development lifecycle with the control, security and governance needed to run AI at scale in production.